**Resolving a relative link inside an MCP skill**

Given `skill://acme/billing/refunds/SKILL.md` linking to `references/GUIDE.md`, an MCP client reads `skill://acme/billing/refunds/references/GUIDE.md`, just as a filesystem path would resolve. It does not start from the top of the `skill://` scheme. The Model Context Protocol's Skills Extension, SEP-2640 (Final, created 2026-04-23), treats references within an Agent Skill as relative paths whose base is the folder holding `SKILL.md`, which it calls the skill's root.